**Step zero for a Claude Tag channel in Terraform**

> Total beginner here. Can I paste in a channel resource and hit apply, or is there homework first?

There's one piece of homework: look the channel up with the Claude Tag API, the beta API for Claude's Slack settings that only Claude Enterprise organizations can use. The result decides your next move.

- **The lookup doesn't return the channel:** add the `anthropic_beta_claude_tag_slack_channel` resource.
- **The lookup returns the channel:** it is already set up, so import it or write out each setting you want to keep.

In the second case, the first `terraform apply` clears any stored setting that `settings` leaves out. That loss is permanent and can turn Claude on or off.